**A merge or checkout left half done by Claude Code's sandbox**

After Claude runs a merge or checkout with Claude Code's Bash sandboxing on, the branch may have switched while one file kept its old contents. The sandbox stopped Git from replacing that file, which may be at a protected path. Open a terminal outside Claude Code, use `git status` to find partially updated files, use `git stash list` to find stashed changes, and finish the operation there. The sign of this problem in Git's output is `unable to unlink old`.